**Worked Example: A Claude Skill That Coaches on Risk Assessments**

*Setting.* YMCA South Australia runs around 50 after-school care and early learning sites, alongside 16 recreation contracts and specialist programs, from metro Adelaide to regional centers like Port Lincoln and Whyalla. A small corporate services team covers risk for the whole network, along with marketing, technology, finance, and people and culture.

*Problem.* According to IT Manager Regan Marshall, Children's Services has a handful of risk assessments per site. Each must meet specific criteria from legislation while also carrying details tailored to the physical location.

*Tool.* The organization has built more than 20 custom Claude skills, which encode organizational knowledge, brand standards and operational procedures so that they do not depend on individual staff. Marshall describes a skill, set up with a bit of context and a few examples, that works in these steps:

1. It reads the site's draft risk assessment.
2. It compares the draft to the legislation.
3. It determines whether the controls are specific enough to that site.
4. It returns coaching questions that address the gaps, not a finished risk assessment.

*Result.* "The director of the site still needs to do all the work; they have just been provided direction," Marshall said.

*Context.* YMCA South Australia handles sensitive data across children's services, health programs and employment records, though not all of it touches AI tools. Values alignment was one reason it selected Claude. Devan Seamans, Head of Marketing and Technology, said Anthropic's approach to safety and its investment in enterprise controls gave the organization confidence to build on the platform.